**Q: Need a CA for a local Claude MCP tunnel test. Exact OpenSSL command?**

This is the command from the Docker Compose quickstart for MCP tunnels on Claude Platform (research preview), in macOS/Linux form, requiring OpenSSL 1.1.1 or later:

```bash
openssl req -x509 -newkey rsa:2048 -nodes \
  -keyout data/ca.key -out data/ca.crt \
  -days 3650 -subj "/CN=mcp-tunnel-ca" \
  -addext "basicConstraints=critical,CA:TRUE" \
  -addext "keyUsage=critical,keyCertSign,cRLSign" \
  -addext "subjectKeyIdentifier=hash"
```

It writes an RSA 2048 key to `data/ca.key` and a CA certificate valid for 3650 days to `data/ca.crt`, with common name `mcp-tunnel-ca`. Each `-addext` flag attaches one of the three extensions. This certificate authority later signs the tunnel proxy's server certificate. On Windows PowerShell the arguments are identical, with backticks replacing the backslashes at line ends.